web-artifacts-builder, a skill in Anthropic's anthropics/skills repository, tells Claude when to test a claude.ai artifact. In general, Claude should avoid testing upfront, because doing so adds latency between the request and the moment the finished artifact can be seen. The skill's instruction is to test later, after presenting the artifact, if testing is requested or if issues arise.